A recently replaced part is a suspect for two reasons: it may itself be causing the failure, or it may have been installed incorrectly. Hence records of past breakdowns, fixes and replacements are weighed by how recent they are together with how closely the symptoms match. Where an asset is new and has no record, the manufacturer's manual and same-model sibling assets stand in, with a statement of which one was used. These rules govern maintenance history in the breakdown-diagnosis skill of Anthropic's Claude for Manufacturing plugin.